# Briefing: the RecordingManager example in the Zoom plugin's cloud recording guide

**Where it lives.** The partner-built Zoom plugin in Anthropic's knowledge-work-plugins GitHub repository has a video-sdk skill, and that skill holds a guide to cloud recording control for the Zoom Video SDK for Web. Its topics are start, stop, pause and resume, status checks, recording events and consent to individual recording. An example class named `RecordingManager` gathers these pieces in one place.

**Initialization.** The `init()` method performs three steps: it gets the recording client (the SDK object with the recording methods), stores the initial status and sets up event listeners.

```javascript
init() {
  this.recordingClient = this.client.getRecordingClient();
  this.currentStatus = this.recordingClient.getCloudRecordingStatus();
  this.setupEventListeners();
}
```

**Status values.** `getCloudRecordingStatus()` reports the present state of the recording. Code compares its result with `RecordingStatus.Recording`, `RecordingStatus.Paused` or `RecordingStatus.Stopped`, after importing `RecordingStatus` from `@zoom/videosdk`.

**Callbacks.** When `recording-change` fires, the manager updates `currentStatus` and calls `onStatusChange`. When `individual-recording-change` arrives with state 'Ask', meaning that the host wants the user's consent to individual recording, it calls `onConsentRequired`.

```javascript
recordingManager.onStatusChange = (status) => {
  updateRecordingUI(status);
};
```

**Guards.** Every recording action in the class throws an error when its condition is not met:

- `start()` throws if `canStartRecording()` returns false or if a recording is already running.
- `stop()` requires that the recording be running or paused.
- `pause()` requires a running recording.
- `resume()` requires a paused recording.